**Plugin uses according to the demo plugin's Greet Command**

The Greet Command of the demo plugin in the Claude Agent SDK for Python repository contains a short statement of what plugins are for. According to its text, plugins can be used to extend Claude Code with four kinds of additions: custom commands, agents, skills, and hooks. The statement appears as something Claude is told to pass on to the user who runs the command. The Greet Command is itself an instance of the first kind, since `greet.md` describes it as "a custom greeting command from the demo plugin."